**`github_token` input of the Claude Code GitHub Action**

`github_token` is an optional input of the Claude Code GitHub Action that supplies the token used for GitHub operations. Leaving it out makes the action authenticate as the Claude GitHub App, as in this step:

```yaml
- uses: anthropics/claude-code-action@v1
  with:
    anthropic_api_key: ${{ secrets.ANTHROPIC_API_KEY }}
```

Be careful about setting it to `${{ secrets.GITHUB_TOKEN }}`. GitHub doesn't trigger workflows on commits made with that default token, so CI won't run on Claude's commits.